**Is extended thinking something I have to switch on in the Claude Desktop Code tab? Actually, I'd like to save tokens on simple jobs, so how do I make sure it's off?**

It's on by default. Extended thinking helps on complex reasoning tasks, at the cost of extra tokens. To disable it, add this line to a saved local environment or to the local environment editor:

```
MAX_THINKING_TOKENS=0
```

Thinking is then switched off on the Anthropic API, but only for models that allow it. A variable in a saved environment reaches only sessions started from that environment. Opus 5 needs one more step: select effort `high` or lower before the session starts.